**My Managed Agents client waits for `session.status_idle` before handling tool calls. Is that fine when the agent runs a workflow?**

Don't wait for idle. A workflow run in Claude Managed Agents (beta) executes many agents in separate threads, and the session can remain `running` while one thread waits on you and the others work. Reply when the event shows up.

Tool calls and confirmation requests from a run's threads come in on the primary stream, and `session_thread_id` identifies the thread. Pass the event's `id` back as `tool_use_id` for a confirmation or `custom_tool_use_id` for a custom tool result. In Python, for an allowed `agent.custom_tool_use` event, with `result` holding your tool's output text:

```python
client.beta.sessions.events.send(
    session_id,
    events=[
        {
            "type": "user.custom_tool_result",
            "custom_tool_use_id": event.id,
            "content": [{"type": "text", "text": result}],
        },
    ],
)
```